Create in AWS is a step in the **Connect storage** dialog box, and it is the origin of the one Amazon S3 setup file that gets run for an Enterprise Frontier Safeguards (EFS) customer-held bucket. The party that runs it is the platform's customer. No other version qualifies: the CloudFormation template and Terraform file shown in Anthropic's documentation exist for review, contain a placeholder for Anthropic's AWS organization ID, and lead to a failed **Test setup** if used.